The NOS connector for Claude comes with two tools, named `latest_articles` and `search_articles`. Both appear under the Tools heading of the connector's page in the Claude marketplace. NOS is the news connector whose listing says that users can ask news questions in Claude and get answers based on the best of nos.nl, and these two tools are the only ones that the listing names.